Nadia created a new Entra app registration so that her fintech team could reach Microsoft Foundry from Claude Code. Her first developer to try it runs `/login` and gets `Microsoft Entra ID refused the sign-in (AADSTS7000218)`.

The team uses in-app Entra ID sign-in, configured in the Enterprise Admin Console, with the `device-code` flow. In that flow, Claude Code shows a code that the developer enters on Microsoft's page in the browser. Claude Code displays the AADSTS7000218 message with this flow, which requires the app registration setting **Allow public client flows**. The fix is made in Entra: Nadia opens the app registration, goes to **Authentication**, and sets **Allow public client flows** to **Yes**. The developer can then sign in again with `/login`, or with `claude auth login --organization-gateway` in a terminal if they use VS Code.